A marketing coordinator at a small bakery chain wants Claude to write announcements the same way every time and has no idea what a blank starting file for that should look like. Anthropic's GitHub repository anthropics/skills answers this with template/SKILL.md, a starter template for a skill. A skill is a folder of instructions, scripts and resources that Claude loads dynamically to improve performance on specialized tasks, and each skill in the repository has its own folder with a `SKILL.md` file.

The template has two parts. YAML frontmatter, a block of metadata between two `---` lines, holds the fields `name` and `description`. A Markdown body follows under a placeholder heading:

```markdown
---
name: template-skill
description: Replace with description of the skill and when Claude should use it.
---

# Insert instructions below
```

The coordinator copies the file, fills in both fields, and writes the announcement instructions in the body.